# Worked Example: A $500.00 Monthly Cap for One Member

A spend limit is a cap on metered spend for one scope and period. In the Anthropic Terraform provider it is declared with the `anthropic_beta_spend_limit` resource. The resource's documentation gives this example, which uses a sample user ID:

```terraform
resource "anthropic_beta_spend_limit" "example_beta_spend_limit" {
  amount = "50000"
  scope  = { user = { user_id = "user_01WxYzAbCdEfGhJkMnPqRsTu" } }
  period = "monthly"
}
```

**Reading the amount.** The quoted value "50000" is a String containing a non-negative integer. It is counted in the minor unit of the organization's billing currency, which is cents for USD, so 50,000 cents gives a cap of $500.00. To confirm which currency applies, read the read-only `currency` attribute, which holds the billing currency's ISO 4217 code.

**Reading the scope.** This configuration fills the `user` block, whose `user_id` is the tagged ID of the member that the limit applies to. The `scope` attribute offers two other optional blocks. The `workspace` block takes `workspace_id`, the tagged ID of the workspace that the limit applies to, and the `organization` block has no attributes listed.

**Reading the period.** With `period = "monthly"`, the whole declaration amounts to a monthly per-user cap of $500.00 in an organization billed in USD.

**Applying it over an existing limit.** Suppose this member already has a monthly limit. An organization holds only one limit per scope and period, so applying the configuration does not add a second one. The resource takes over the existing limit and sets its `amount` to "50000". From then on, destroying the resource deletes that limit, even though the limit existed before the resource was applied.